**Q: After the user clicks authorize on Zoom, what does my app get back, and what happens next?**

Zoom redirects to your app's callback URL with two values in the query string: the authorization code and the same `state` value your app sent. `state` is the random OAuth parameter used against Cross-Site Request Forgery (CSRF). The flow shown in the partner-built Zoom plugin for Claude, in anthropics/knowledge-work-plugins, uses a placeholder state of "abc123", so the redirect looks like this:

```
/callback?code=xyz&state=abc123
```

Your app then retrieves the state it stored in the user's session and checks that the two are equal (`state === sessionState`). Exchanging the code for a token is the last step of the flow and comes after that equality check.